Suppose a coordinator agent and the agent serving as its subagent were created with different IAM roles in `execution_identity`, on the beta of Claude Managed Agents for Amazon Bedrock. Which role does the subagent use within the coordinator's session? It uses the session's role, so the permissions that matter for its work there are those of the session's IAM role.